**Confirming that outsiders can't reach a runner**

A machine or pod missing from the allowed paths in the network table should be unable to connect to a Claude Code self-hosted runner. To verify this while setting up the self-hosted Agent Proxy (public beta), begin on the running runner itself and make sure a loopback request gets an answer. Only then try from the disallowed machine or pod, where the request must fail. The endpoint to request in both steps is the runner's `/healthz`.